**Worked example: from a Hugging Face dataset to a training run with the Adaption plugin**

This example follows a user of the Adaption plugin for Claude through three prompts that appear as examples in the plugin's Claude marketplace listing.

**1. Take stock.** The user writes "List my Adaption datasets". The plugin's inspection tools are `list_datasets`, `get_dataset`, `get_dataset_status`, `get_dataset_evaluation` and `get_dataset_export_links`, and the first one fits this request.

**2. Bring in data.** Next comes "Import this Hugging Face dataset and adapt it for fine-tuning". Hugging Face is one of three import sources, alongside Kaggle and Google Sheets. Adapting means running the data through Adaption's processing pipeline. Adaptation spends credits, so its tool supports an estimate mode, and Claude can show the cost before the job launches. The user can also review the dataset's quality evaluations.

**3. Train.** The third prompt is "Start fine-tuning on my adapted dataset and pick a suitable base model". A base model is the existing model that fine-tuning starts from. Five tools serve this stage:

- `list_training_models`
- `recommend_autoscientist_hyperparameters`
- `create_autoscientist_run`
- `get_autoscientist_run`
- `list_autoscientist_runs`

AutoScientist is the name of the training runs that the plugin launches. Training also consumes credits, so a cost estimate is available here too.

Two of the three steps involve spending: adaptation and training. Estimate mode also covers augmentation, translation, localization and generation, since every tool in the plugin that spends credits supports it.